**Two search refusals in Claude Code**

`a path one of its Read deny rules is written through changed while the search was being prepared. Retry.` appears when a `Read` deny rule for the search names a path passing through a symlink, and that link changed during preparation.

`it could not be opened (EACCES) — it is unreadable, or is being replaced concurrently.` appears when the search root exists but couldn't be opened. The code in parentheses is the operating system error. Both arrive as the tool result, and the search doesn't run.